The claude-md-improver skill in Anthropic's claude-md-management plugin treats discovered commands and workflows as the first kind of content to record in a CLAUDE.md file. Its update guidelines illustrate this with a Build heading that lists each command beside a brief note on what it does:

```markdown
## Build

`npm run build:prod` - Full production build with optimization
`npm run build:dev` - Fast dev build (no minification)
```

The stated reason is that the entry "Saves future sessions from discovering these again."